Tomás, a platform engineer at a manufacturing firm, likes the idea of someone else running his agent's loop. His hesitation is about the agent's tools: he wants them to run on the company's own machines, and he assumes that handing off the loop means handing off everything.

Managed Agents separates those two concerns. Anthropic always hosts the agent loop, but tool execution can happen in either of two places. One is a cloud sandbox that Anthropic manages. The other is a self-hosted sandbox on your own infrastructure.

Tomás can choose the self-hosted sandbox: the loop stays with Anthropic while the tools execute on his side. A colleague with no such preference could pick the Anthropic-managed cloud sandbox. Only a need to run the loop itself in-house would point Tomás toward hosting the Claude Agent SDK instead.